Job title and company are the two dimensions by which a Claude user can get LinkedIn Ads reports from one plugin in the Claude marketplace, according to its listing. Budgets, bids and targeting can be managed with the same tool, though an adjustment to any of them stays pending until the user approves it. The listing attributes both functions to Markifact's LinkedIn Ads MCP, offered through the plugin LinkedIn Ads by Markifact.